Debugging a complex Claude support prompt gets easier when each piece can be changed separately, so the advice is to split it into subsections and write them task by task. Anthropic's Python car insurance example holds every piece in its own string constant inside `config.py`. The piece for greeting customers and giving general guidance encloses the company story, product list, hours and phone number in `<static_context>` tags, shortened here:

```python
STATIC_GREETINGS_AND_GENERAL = """
<static_context>
Acme Auto Insurance: Your Trusted Companion on the Road

Business hours: Monday-Friday, 9 AM - 5 PM EST
Customer service number: 1-800-123-4567
</static_context>
"""
```

That constant is named `STATIC_GREETINGS_AND_GENERAL`.